# How to fetch the full Claude model catalogue with curl

`GET /v1/models`, the List Models endpoint of the Claude API, reports which models are available for use in the API, ordered with more recent releases at the top. A bare call returns one page and leaves out retired models.

**1. Make the basic request.**

```bash
curl https://api.anthropic.com/v1/models \
    -H 'anthropic-version: 2026-10-21' \
    -H "Authorization: Bearer $ANTHROPIC_API_KEY"
```

The endpoint takes two optional headers, `anthropic-version` and `anthropic-workspace-id`.

**2. Choose the lifecycle stages.** A lifecycle stage says where a model stands between release and retirement. Without a filter you receive `active` and `deprecated` models. The `lifecycle[]` query parameter accepts up to 3 values from `active`, `deprecated` and `retired`, and matches models in any of them. Retired models appear only when you name `retired`.

**3. Set the page size.** `limit` defaults to `20` and accepts `1` to `1000`.

```bash
curl -g "https://api.anthropic.com/v1/models?limit=1000&lifecycle[]=active&lifecycle[]=deprecated&lifecycle[]=retired" \
    -H 'anthropic-version: 2026-10-21' \
    -H "Authorization: Bearer $ANTHROPIC_API_KEY"
```

The `-g` flag stops curl from treating the square brackets as a pattern.

**4. Follow the cursor.** Pagination uses object IDs as cursors. When the response has `has_more` set to true, repeat the request with `after_id` set to the response's `last_id`. That returns the page immediately after that object. To move backwards, pass `first_id` as `before_id`, which returns the page immediately before it.